**Q: I'm curious what the single-agent-loop-kit audit disliked in the support-desk router prompt. Anything outdated or contradictory in there?**

Both. The plan from the 2026-10-08 audit in anthropics/single-agent-loop-kit calls "Think step by step", found in the router and returns prompts, old-model scaffolding. It says the router's "MUST NEVER answer yourself" rule (`router.md:3`) is removed at the first fold, the first time a subagent's job moves into the main agent.

It also flags three conflicts among the router's rules. Orders before shipping (`router.md:17`) clashes with shipping first for timing (`router.md:18`). Returns first even if the customer asks something else (`router.md:19`) fights cross-domain requests such as golden task t11. And "concise" (`router.md:22`) conflicts with a mandatory closing line (`router.md:23`).